**Surely the business products are all zero-retention capable? I'm thinking Claude Teams, Claude Enterprise, and the Excel add-on.**

That assumption doesn't hold. The Claude Teams and Claude Enterprise product interfaces are not eligible for zero data retention (ZDR), and Claude for Excel is not currently ZDR-eligible either. A single exception exists: Claude Code on Claude Enterprise has its own ZDR offering, separate from the legacy zero data retention (Legacy ZDR) arrangement for the Claude API. Only qualified Claude Enterprise accounts can get it, and Anthropic has to enable it separately. Because eligibility for Claude for Excel is stated as a current status, check your contract terms or ask your Anthropic account representative for the latest position.